`claude-mythos-5` identifies Claude Mythos 5, which Anthropic offers for defensive cybersecurity work. Underneath, it is the same model as Claude Fable 5, so its specifications and its pricing match those of Claude Fable 5. What sets the Mythos offering apart is who may use it: access is limited to organizations that have been verified through one of Anthropic's verification programs.